**Reducing indirection in anthropic-sdk-python constructors**

Less indirection is the reason contributors to Anthropic's Python SDK avoid splitting construction logic into a standalone `resolve_*()` function. If a piece of logic never builds anything but one object, its place is the `__init__` of that object. A separate function is acceptable when some other code rebuilds instances elsewhere. This convention is recorded among the rules for functions and methods in CLAUDE.md, the contributor guide of the anthropics/anthropic-sdk-python repository.